Anthropic's Founder's Playbook, a guide for AI-native startups, warns founders at the MVP (minimum viable product) stage that early traction is not the same as product-market fit. It attributes launch energy to ephemeral forces, such as the founder's friends, prospective buyers at an investor's other portfolio companies, or a Hacker News headline that drives a spike. According to the guide, none of these reliably predicts what happens at week six or week twelve, when the initial boost has faded.